A build engineer has a launch script that exports debugging variables and tightens process limits before it starts Claude Code. After an update, the variables seem to have no effect, and he wants to know whether his limits are still suitable.

Claude Code 2.1.339 (December 7, 2026) changed the binaries for every platform to be compiled ahead of time. Two consequences matter for his script:

- The binaries ignore `BUN_INSPECT` and most `BUN_OPTIONS` flags. This holds on every platform.
- On Linux and macOS, they need a stack limit of at least 540 KB.

He should stop relying on `BUN_INSPECT`, and expect most of the flags he passes through `BUN_OPTIONS` to do nothing. If the script lowers the stack limit on a Linux or macOS machine, it has to keep the value at 540 KB or more.